A replayed Claude API request whose beta-gated fields are rejected may have lost a header. This can occur when warming the prompt cache with a `max_tokens: 0` keep-alive call that copies the earlier body but not everything sent with it. Save the headers along with the body and send both again. The header that those beta fields depend on is the original request's `anthropic-beta`.